"This is primarily a people transformation," Canto CEO Wain Kellum told Anthropic about the company's move to an agentic operating model with Claude. That view decided who would be accountable for working with functional leaders and for aligning people, process and technology. Canto assigned the work to its Chief People Officer, tasking her with the role of Chief Transformation Officer.